**Q: I've signed plenty of AWS requests with curl. For updating a Claude managed agent on Claude Platform on AWS, I assumed the SigV4 service name would be `bedrock`. Is that right?**

No, the signing service name is `aws-external-anthropic`. On Claude Platform on AWS, the Update Agent request of the Claude Managed Agents beta (`POST /v1/agents/{agent_id}`) is signed with AWS Signature Version 4 (SigV4) through two curl options:

```bash
--aws-sigv4 "aws:amz:$AWS_REGION:aws-external-anthropic" \
--user "$AWS_ACCESS_KEY_ID:$AWS_SECRET_ACCESS_KEY"
```

The first option carries your region and, in its last segment, the service name. The second supplies your AWS access key ID and secret access key, joined by a colon. That service name is also the first label of the host you call, `aws-external-anthropic.$AWS_REGION.api.aws`.